A developer at a language-tutoring startup keeps two saved sign-ins for the `ant` CLI, the command-line tool for the Claude API: one for daily work and one named `other-ws` for lesson-generation experiments. Before a batch of test calls, she wants to look at the second one. Her habit is to switch over to it, look around, and switch back, and she sometimes forgets the last step.

Each saved sign-in lives under a profile, and `ant profile get` inspects a specific profile when given the `--profile` flag and a name:

```bash
ant profile get --profile other-ws
```

The command belongs to the `ant profile` subcommands, which inspect and edit profile state directly. The flag matters here. Any `ant` command that doesn't name a profile uses the active profile, so leaving out `--profile other-ws` would inspect her daily one instead.